**Q: Must I tag a specific block for Claude prompt caching, or can the API choose? And if I do tag blocks myself, is there a ceiling?**

The Claude API can choose. Pass `cache_control` as a top-level argument to `messages.create()`, with a value such as `{"type": "ephemeral"}`, and the breakpoint (the point up to which the prompt is cached) lands automatically on the last cacheable block. That is the simplest route whenever exact placement doesn't matter to you.

Explicit placement means attaching the marker to a block directly:

```json
"system": [
  {"type": "text", "text": "<large shared prompt>", "cache_control": {"type": "ephemeral"}}
]
```

This gives fine-grained control, with a limit of 4 `cache_control` breakpoints in a single request.